**Who waits when a new agent is launched (Python Agent SDK)**

By default your main agent does not wait for an agent it starts: the work goes to the background and the tool result reports `status: "async_launched"`. A subagent that starts another agent does the opposite and waits, as of Python Agent SDK v0.2.169. One exception applies to that nested case, since an agent whose definition has `background` set to `True` goes to the background anyway. These defaults take effect when Claude leaves the `run_in_background` input out of a call to Claude Code's `Agent` tool.